Cache hits and refreshes, meaning reads of a prompt prefix from Claude's prompt cache, are priced as a multiple of a model's base input price, and that multiple depends on the model. It is 0.025x on Claude Fable 5.2, Claude Mythos 5.2, Claude Fable 5.1 and Claude Mythos 5.1. It is 0.05x on Claude Opus 5.6, Claude Opus 5.5, Claude Sonnet 5.6 and Claude Sonnet 5.5. Every other Claude model, including Claude Fable 5, Claude Opus 5 and Claude Sonnet 5, uses the standard 0.1x multiplier.